A retail analytics startup runs everything in Google Cloud and wants its Rust service to reach Claude there. The lead developer assumes this means hand-writing a client for that cloud.

The Anthropic Rust SDK (beta) provides a client for each cloud platform. Using one takes two steps: turn on the platform's Cargo feature, an optional part of the crate, and import its module from `anthropic::platforms`. For Claude Models on Google Cloud (Google managed), the feature and the module are both called `vertex`:

```bash
cargo add anthropic --features vertex
```

```rust
use anthropic::platforms::vertex;

#[tokio::main]
async fn main() -> anthropic::Result<()> {
    let client = vertex::ClientBuilder::from_env()
        .region("global")
        .project("my-project")
        .build()?;
    Ok(())
}
```

The startup replaces `"my-project"` with its own project. The other platform features are `bedrock`, `aws`, `google-cloud` and `foundry`, and they follow the same two steps.